An equity research analyst covering a specialist packaging maker has drafted a peer list. One peer closes its books in June while the others close in December, another is a sprawling group with many divisions, and a third earns money in a very different way.

The comps-analysis skill in Anthropic's financial-services GitHub repository teaches Claude to build comparable company analyses, where the peers are called "comps". It names three comparability red flags in a peer set. Different fiscal year ends are one, because they cause timing problems. Mixing pure-play companies, which focus on a single business, with conglomerates is another. The third is labeling materially different business models as "comps".

Her list raises all three: the June company has a different fiscal year end, the group is a conglomerate beside pure-plays, and the third has a different business model. The skill advises excluding a company when in doubt.